**My Anthropic SDK has no model constant for Claude Opus 5.6. Where is it?**

It comes with the latest version of your SDK, so update the package to get the constant, the predefined name that stands for the model ID `claude-opus-5-6`.

Check the version number as you update. If the latest release is a new major version compared with the one you have installed, the update carries a second task: you also need to migrate your code to API version `2026-10-21`. This API version step is tied to crossing a major SDK version, so find out whether you are crossing one before you plan the work.